An empty string response from Claude still shows a non-zero `output_tokens` count in the Messages API. This follows from how calls are processed: requests are reformatted for the model and output is parsed afterward, so token counts and visible text do not line up exactly. Those counts matter because Anthropic bases both billing and rate limits on tokens, which represent the underlying cost to its systems. They are returned in the response's `usage` object.